**Q: I keep wondering why an AI company that talks so much about safety would put its assistant inside a web browser at all. What was Anthropic's thinking?**

A: In its August 25, 2025 announcement of Claude in Chrome, Anthropic said it views browser-using AI as inevitable. Its reasoning was that so much work happens in browsers that letting Claude see what a user is looking at, click buttons and fill forms would make it substantially more useful. Anthropic also acknowledged that browser-using AI brings safety and security challenges that need stronger safeguards. It called this safety work especially urgent because browser-using agents powered by frontier models were already emerging at the time.